The Claude Code CLI works on every provider that Claude Code supports: a Claude subscription, the Anthropic Console, Amazon Bedrock, Claude Platform on AWS, Google Cloud (Anthropic managed), Google Cloud (Google managed), and Microsoft Foundry. The rest of the feature set is not identical across those seven options. Your method of authentication decides which Claude Code features you can reach, so the CLI is common to all of them while some other features depend on the provider.